**I thought I had to open a file before I could chat with Claude Code in VS Code. Isn't the little icon in the editor the only way in?**

No, that icon is only one entry point. The Claude icon at the top right of the editor opens the Claude Code chat panel while you have a file open. If nothing is open, use the **Claude Code** entry in VS Code's Status Bar instead. That one brings up the chat panel whether or not a file is open, so there is no need to open a file just to start talking with Claude.